Delivering new value propositions to customers "faster and easier than ever before" ranked among the most exciting ways T-Mobile was using Claude, in the view of one of the company's executives. The remark appeared in the article about T-Mobile that Anthropic published on December 17, 2026. Its speaker was T-Mobile's Executive Vice President and Chief Information Officer, Jeff Simon.